`provider_config` is a nested object in the Claude API's `ExternalKey` object, which is a CMEK external key config. In an example for an AWS key, it holds four fields: `type` set to `"aws"`, a `kms_arn`, a `region` and a `role_arn`.

```json
"provider_config": {
  "kms_arn": "arn:aws:kms:us-east-1:111122223333:key/abcd1234-5678-90ab-cdef-000011112222",
  "type": "aws",
  "region": "us-east-1",
  "role_arn": "arn:aws:iam::111122223333:role/anthropic-cmek"
}
```